The field `upstream.allowed_ips` holds the IPv4 addresses or ranges that `mcp-proxy`, the proxy of the Claude Enterprise MCP tunnel stack, is permitted to connect to. Left unset, it covers three ranges: `10.0.0.0/8`, `172.16.0.0/12` and `192.168.0.0/16`. A value that you set takes the place of that entire list and is not added to it. A custom list therefore has to repeat each private range that your other MCP servers use, for example `10.0.0.0/8`.